Every tool that an internal Model Context Protocol (MCP) server lists becomes its own entry on the Claude Managed Agents (beta) agent when the server is wrapped for a self-hosted sandbox. A paginated tool list must be declared in full, page by page, and the worker that serves the tools has to list an identical set of pages. Translation is direct, since MCP's `name` and `description` keep their names and `inputSchema` becomes `input_schema`. The entry type that receives these fields is `custom`.